The message `Schema is too complex for compilation.` accompanies a 400 error in Claude structured outputs. It signals that the request went past the internal limits on compiled schema size. The measure is the combined complexity of the schemas in the request, which has exceeded what the Claude API can compile efficiently. A request can receive it while staying within the explicit limit of 256 tools with `strict: true` (some limits differ on Claude 5.5 and earlier models). Reducing schema complexity is the remedy.